**Q: We run most of our infrastructure on a big cloud provider. I assumed the Claude Code Base Action only talks to the Anthropic API directly, so it wouldn't fit our setup. Am I right about that?**

That assumption is mistaken. The Claude Code Base Action (`anthropics/claude-code-base-action@beta`), which runs Claude Code in GitHub Actions workflows, can also use three cloud platforms with OIDC authentication. The `use_bedrock` input selects Amazon Bedrock, `use_vertex` selects Google Vertex AI, and `use_foundry` selects Microsoft Foundry. All three inputs are optional, and each defaults to `'false'`, so the action uses none of these platforms unless your workflow turns on the matching input. Direct Anthropic API authentication remains available through `anthropic_api_key`.